**Channel memory (Claude Tag)**

Channel memory in Claude Tag is made up of facts Claude retains while working in a Slack channel. It includes facts that people told Claude to remember and notes that Claude writes itself. Each channel keeps its own entries. From a public channel, Claude can also save workspace notes, which it reads in every channel in the workspace.